Hana leads a team whose TypeScript service starts new conversations with Claude, picks old ones back up, and sometimes asks a standalone question. A junior engineer asks her where the choice of model belongs in each of those three code paths.

With the Claude Agent SDK V2 API (functions prefixed `unstable_v2_`), the answer is the same in all three: each function accepts an options object in which the model is set, for example `{ model: 'sonnet' }`.

```typescript
// New session
await using session = unstable_v2_createSession({ model: 'sonnet' });
```

```typescript
// Existing session
await using session = unstable_v2_resumeSession(sessionId, { model: 'sonnet' });
```

```typescript
// One-shot call
const result = await unstable_v2_prompt('Question?', { model: 'sonnet' });
```

Only the position differs. The options object is the first argument of `unstable_v2_createSession`, while it follows the session ID in `unstable_v2_resumeSession` and follows the prompt text in `unstable_v2_prompt`.